**Q: I came across something called Claude for Manufacturing on GitHub. What is it, and is it a supported product I can count on getting fixes for?**

Claude for Manufacturing is a plugin in Anthropic's `claude-plugins-official` GitHub repository. It bundles skills for the work a plant runs on, such as quoting make-to-order jobs, writing nonconformances and 8Ds, diagnosing breakdowns and reporting the morning numbers.

Don't count on fixes. Its README labels it a reference implementation that is not actively maintained or monitored and is not accepting contributions. Issues and pull requests may not receive a response, and the project is provided AS IS, without warranty.